`enabled` and `guest_policy` are two Claude Tag settings that read-only mode locks with no exception. The first controls whether Claude is on, and the second is the guest policy. While the mode is on, claude.ai and Slack refuse manual changes to either one on channels, group direct messages, workspaces, and the Slack defaults, which are Claude Tag's **Slack** page in claude.ai. The Claude Tag API is in beta and available only to Claude Enterprise organizations.